Code w/ Claude 2026 Tokyo was planned as a mostly English-language event, with some sessions presented in Japanese and marked as such on the agenda. Among the Japanese sessions were "How to integrate Claude into your daily life" and "The last mile is the spec." Live simultaneous interpretation was offered in both directions throughout the event. Office hours were held in English.